# Checklist: what to gather before reporting a Claude API request to Anthropic (TypeScript SDK)

Work through these items when a call made with `@anthropic-ai/sdk` behaves oddly enough to report.

**1. Find the request ID.** This identifier, shaped like `req_018EeWyXxfu5pfWkrYcMdjWG`, originates in the API's `request-id` response header, and it belongs in the report. Its location varies with the call:

- Most methods, `client.messages.create()` among them, return an object with a `_request_id` property.
- A stream from `client.messages.stream()` carries `stream.request_id`. Read it inside a `text` event handler or once `await stream.finalMessage()` has resolved.

**2. Confirm that the right object was logged.** Only the top-level returned object has `_request_id`. A content block or other nested object lacks it, and so does a message assembled from a stream.

```typescript
import Anthropic from "@anthropic-ai/sdk";

const client = new Anthropic();

const stream = client.messages.stream({
  max_tokens: 1024,
  messages: [{ role: "user", content: "Hello, Claude" }],
  model: "claude-opus-5-6"
});
await stream.finalMessage();
console.log(stream.request_id);
```

**3. Establish whether a response existed.** On an `Anthropic.APIError` subclass, `status` and `headers` describe the response. If both are `undefined`, nothing came back. Optional chaining, as in `err.headers?.get("retry-after")`, keeps the logging code from failing in that case.

**4. Rule out causes on the client side.** An `APIError` check matches failed connections and 4xx or 5xx responses, but it also matches `APIUserAbortError`, which means that the application cancelled its own request. An error that fails the check may be a plain `AnthropicError`, the parent class of `APIError`. That one signals a failure inside the SDK, such as its refusal to send a long non-streaming request.